Two colleagues compare HTTP 401 errors from the Claude for M365 add-ins. One was told to sign out and back in, the other wasn't, and the IT trainer writing the internal FAQ wants to explain the difference.

On LLM gateway, Microsoft Foundry, and Vertex AI with `gcp_base_url` connections, the 401 error first says the request wasn't allowed, then says to try again and to contact the administrator. It also suggests signing out and back in where a new sign-in can bring a new token or key, such as with Microsoft Entra ID or Google sign-in. In Claude for Outlook, a sentence about which models Outlook needs can take the place of the try-again sentence.

The trainer adds a caution: logging out deletes saved Outlook conversations, so the token and configuration checks come first.